`thinking` and `signature` are the two fields that a thinking block fills in as it streams from the Claude Messages API. Both equal `""` in the block's `content_block_start` event:

```sse
event: content_block_start
data: {"type": "content_block_start", "index": 0, "content_block": {"type": "thinking", "thinking": "", "signature": ""}}
```

The text for `thinking` follows in `thinking_delta` events. The value for `signature`, which the API uses to verify the block's integrity, follows in a `signature_delta` event sent just before `content_block_stop`. With a display setting of `"omitted"`, a block that holds reasoning still streams at least one empty `thinking_delta` and then its signature.